**An internal tool server that Claude should call**

Suppose your team runs a Model Context Protocol (MCP) server on an internal host and wants Claude to use its tools from a Messages API request or a Claude Managed Agents session. The feature for this is MCP tunnels on Claude Platform, currently in research preview. Neither product reaches the server until the tunnel has both an active CA certificate and a connected tunnel stack, the two components you deploy in your network. Don't plan on reusing it in claude.ai: Console-created tunnels aren't available as connectors there.